Sign-up for the Claude Team plan for scientists has three steps. First, the principal investigator (PI) or lab lead starts an application on the program page at claude.com/programs/team-plan-for-scientists. Second, the applicant verifies eligibility by confirming their institutional affiliation; most applications are reviewed within seven business days. Third, once approved, the applicant gets an email and can set up the workspace and invite the group right away.